**Troubleshooting Claude limit resets**

A limit reset is an offer that restores usage on a Claude account through a button labeled "Reset for free." These are three problems people meet with it.

**I can't find the button in Claude Code.**
The button isn't currently available in Claude Code in the terminal or IDE. Switch to Claude in a browser, Claude Desktop or the mobile apps, where you can find it in Settings > Usage. The same button also appears on the message shown when you reach a limit. Usage limits are shared across your Claude account, so whatever the reset restores applies in Claude Code too.

**I used a reset on a Team plan and a limit is still in the way.**
Some Team plans have shared daily and weekly limits on the total usage of the whole team. A limit reset leaves those shared limits uncleared, so they can still apply after your reset.

**My reset disappeared after I changed plans.**
When a cancellation or downgrade takes effect, an unused reset stops being available on the Free plan or the lower plan. Going back to the same plan or a higher one before the reset expires may not return it, as Anthropic gives no guarantee. Open Settings > Usage to find out. A reset that is listed there is one you can use.